The discernment-nudge skill in Anthropic's anthropics/skills GitHub repository defines its nudge as two or three follow-up questions that the user could send back to Claude. It sets a firm ceiling: "Two or three prompts, never more." Every question has to reference something concrete from the answer Claude just gave, and the skill names a number, a named step and an assumption as the kinds of thing to point at.